To turn up guidelines specific to one company in Notion, a search can pair that company's name with "brand". Two further places to look are databases and tags: databases called "Brand Assets", "Marketing Resources" or "Content Library", and pages carrying the tag "brand", "marketing" or "style". These tips come from the Notion search strategy of the discover-brand skill, part of Tribe AI's Brand Voice plugin.